Exporting OpenTelemetry spans from the Claude API can break at several points between the API and your endpoint. If no connection could be made, the Claude Console reports "Connection failure". If the trouble is with TLS, such as a certificate problem on the endpoint, the error reads "TLS failure". An endpoint that is too slow to answer produces "Timeout".